"Shared with you" is a heading on the Claude Plugins page. It lists the plugins that colleagues have shared with the user through plugin sharing, a feature of Team and Enterprise plans. The screenshot in Anthropic's changelog entry "You can now share plugins" shows two plugins under this heading, shared by Theo and Mila.